A developer writing a garden-planning app defines one data type for chat turns, with the body typed as a string. Outgoing questions work fine, but the code breaks when it tries to store Claude's reply, which arrives as a list.

The Messages API treats the two directions differently. In a request, a message's `content` can be a string or an array of blocks. In a response, `content` is an array of blocks. Both of these request messages have a valid shape:

```json
{"role": "user", "content": "When should I plant garlic?"}
```

```json
{"role": "user", "content": [{"type": "text", "text": "When should I plant garlic?"}]}
```

The app's request type should allow both forms, and its response type should expect an array. Because requests accept arrays, a response's `content` can be added to `messages` unchanged as an `assistant` message when the gardener asks a follow-up question.